**Why a reworded answer passed and an incomplete one failed**

A more concise answer with the same numerical limits as the reference passed. An answer that skipped the AWS CLI prerequisite for Bedrock failed. The difference was substance: rewording and non-contradictory additions were accepted, while missing critical information or a contradiction of the reference Correct Answer led to an incorrect mark. These verdicts came from Claude 3.5 Sonnet, acting as the LLM judge in the end-to-end evaluation of the Claude Cookbook's retrieval augmented generation guide, published July 2, 2024.